**One department has a Claude Team plan on our company domain. Will our Enterprise domain claim sweep those accounts in too?**

No, claiming Team plan accounts isn't supported. Domain claiming, the Claude Enterprise feature that lets admins discover, claim, and migrate existing accounts on a verified company domain, applies only to individual accounts. Those are personal accounts on the Free, Pro, and Max plans.

If some employees on your domain have personal Pro accounts and a department uses a Team plan, the claim can cover the personal Pro accounts but not the Team plan accounts. The account list that you review after verifying the domain likewise shows existing personal Free, Pro, and Max accounts that aren't already in your organization.